A privacy specialist at an online retailer opens an email from a customer who wants to know what personal information the company keeps about her. The specialist wants to draft a reply. This kind of inquiry is a data subject request, and the `/legal-response` skill in Anthropic's Legal Productivity Plugin (GitHub repository anthropics/knowledge-work-plugins) covers it:

```
/legal-response dsr
```

After the escalation check, Step 4 (Gather Specific Details) tells Claude to prompt the user for what is needed to customize the reply. For this inquiry type there are five items: the requester's name and contact information; the type of request (access, deletion, correction, portability, opt-out); what data is involved; the applicable regulation (GDPR, CCPA, CPRA, other); and the response deadline. The skill does not provide legal advice, and qualified legal professionals should review the reply before it is sent.